**Which part of my credential payload is this 403 complaining about?** Sending a vault credential request to the Claude API from a `limited` cloud sandbox, Claude Managed Agents beta. The response begins:

```
Requests sent from a sandbox with restricted network access are not allowed to set
```

**Answer:** It points at the `auth` field. That opening is used for vault credential requests rejected because of what they set there. If you work in the C# or Go SDK, the field appears as `Auth`. A key owned by another organization produces a different 403 on vault calls, one that mentions the organization. The rejection comes from the Claude API, so adding hostnames to `allowed_hosts` won't clear it. Make the request from outside the sandbox, and leave `unrestricted` networking off, since it lets anything in the sandbox leave.